Requests for figures reach a warehouse operations lead at unpredictable times, and she worries about answering them from numbers that have gone stale. She wants a report whenever someone asks, built on data that is current.

The Claude marketplace listing for Coupler.io, a plugin that connects data sources and apps for analysis with Claude, speaks to this under the heading "Always stay up to date." It says that Coupler.io keeps data fresh based on the schedule that the user creates, so Claude delivers on-demand reports and insights whenever they are needed.

The work is split in two. She creates the schedule, and Coupler.io refreshes the data according to it. When a request arrives, she asks Claude for the report. Freshness, as Coupler.io describes it, follows the schedule that she has set.